A session budget in Claude Managed Agents (beta) is a cap on what one session spends, and the spend of dynamic workflow runs counts toward it. It has to be set when the session is created; an existing session can't have one added. Once the session reaches the budget, its runs pause. Raising the budget or removing it resumes the runs that the budget paused. The amount, `max_list_cost.amount`, is given in cents.